The keg-tracking assistant at a craft brewery works again, and its developer is left with two one-off tokens he requested during the repair. He used one and abandoned the other, and he plans to just forget about both.

These are setup tokens for a Claude Enterprise MCP tunnel, pasted in when running the setup component. After correcting a tunnel domain or ID, the first cleanup step is always done, whether or not another tunnel was involved:

1. An Owner (Owner or Primary Owner) opens the correct tunnel's page from **Organization settings > Tunnels** in claude.ai.
2. Under **Setup tokens**, the Owner revokes each setup token that the developer got for this tunnel, skipping any that is already revoked.
3. If the install uses Helm, the developer deletes any `tunnel-setup` Secret.

Both of his tokens count, including the abandoned one.